A doctoral student in graph theory checks on a long run and sees that workers have proved the last missing step for two more families of graphs. She wonders why the summary still reports no headway. She is using `/math-proof:siege`, the multi-agent skill of the math-proof plugin for Claude Code in anthropics/claude-plugins-official. From round ESC_ROUND on, its judge reduces the goal to a chain of proved results plus one unproved "missing statement" and applies a progress test. Settling more of the objects while the hard part of that statement stays open only narrows it, so it does not count. An equivalent reformulation does not count either. Both results are kept: the judge records them in the summary's Standing results section, which the final document is built around if the goal is not reached.